**Q: What happens in the report when some of the Claude Security plugin's researcher agents never come back with results?**

The gap has to be disclosed. When `coverage.researchersReturned` is below `coverage.researchersDispatched`, the report spec of the Claude Security plugin for Claude Code requires `CLAUDE-SECURITY-RESULTS.md` to say how many researchers did not return and that their reading is missing from this scan. Each entry of `coverage.lostResearchers` is named by its reading, with its reason quoted. With more than 10 entries they are grouped by reason instead, each group with what its researchers were sent to read. Only the recorded reason may be used to explain why a researcher did not return. Wherever the report says what the research covered or read, including in "What was verified", it credits only the readings in `coverage.returnedReadings`.